Two functions matter most on one AI support platform for financial institutions: reading a customer's query against a knowledge graph to answer it accurately, and carrying out standard operating procedures (SOPs) by working out the right next step and using the relevant tools. Anthropic's case study reports that both are assigned to Claude on the platform of Gradient Labs, whose Dimitri Masin highlighted the model's performance in each.